An MCP Task call that Anthropic's server closes with an error result may still be working on the other side. In Claude Managed Agents (beta), an MCP Task is a long-running MCP call in a session with async tools, and its work might complete on the MCP server after the close. In three cases the MCP server gets no cancel request: the call reaches its time limit, the MCP server rejects a status check, or status checks keep failing.